**The five steps of evaluation-driven Skill development**

Evaluation-driven development builds an Agent Skill (instructions for Claude in a `SKILL.md` file) in this order:

1. **Identify gaps:** run Claude on representative tasks with no Skill, and document specific failures or missing context.
2. **Create evaluations:** build three scenarios that test those gaps.
3. **Establish baseline:** measure Claude's performance without the Skill.
4. **Write minimal instructions:** add just enough content to address the gaps and pass the evaluations.
5. **Iterate:** run the evaluations, compare the results against the baseline, and refine.